**Claude Managed Agents: web domain controls (August 19, 2026)**

Claude Managed Agents gained website controls in an entry that Anthropic posted to the Claude changelog on August 19, 2026, titled "Choose which websites a Claude Managed Agents agent can read." A developer sets allowed domains or blocked domains on two of the agent's tools, web search and web fetch, and those settings decide what the agent reads on the web. The changelog lists the account type for this change as API.